# Migration note: extending a local session integration to remote sessions

An integration with Claude Platform's Compliance API that has read only local sessions, which run on users' machines, has had a single budget to track: the shared limit of 600 requests per minute per parent organization. Adding remote sessions, which run in the cloud, breaks three assumptions.

**One request, one budget.** Remote session endpoints consume the shared limit and also a second request budget, keyed to the parent organization in the same way. Listing remote sessions with `order_by=updated_at` adds a further layer: once the shared limit lets such a request through, it counts against a lower limit for that sort order.

**The headers explain the refusal.** If the second budget returns the 429, any `anthropic-ratelimit-*` values describe the shared limit, so they can look healthy on a refused request. `retry-after` is always `1` there, a minimum wait that does not reveal when the budget resets. Back off exponentially when the 429 comes back.

**The headers always mean the shared limit.** On the `order_by=updated_at` list, `anthropic-ratelimit-requests-*` can describe the shared limit or the lower limit for that order. A refusal by one of the two reports that one. Otherwise the headers show whichever of the two has fewer requests left. The Security posture endpoint follows the same rule with its own lower limit.

**Before rollout,** redo the rate plan for any scheduled Activity Feed polling. Remote session calls draw on the same shared limit, and the figure to hold under it is the combined rate of all keys, linked organizations, and concurrent workers. Let the poller slow down as `anthropic-ratelimit-requests-remaining` drops.